Tagging a backlog of several thousand archived documents is a job where nobody is waiting on each individual answer. Work of that kind can be run on the Claude API for 50 percent less, which leaves more of a Claude Max, Ultra, or Team plan's included monthly API credits for other projects. The discount comes from sending the requests through the Message Batches API, the option for anything that can wait for its response.